# How to make Claude Tag answer a kind of question without being tagged

These steps apply to a channel whose **How Claude participates** setting is on the default option, **Respond automatically**. Under that option Claude Tag reads both top-level messages and thread replies in a channel it belongs to, tagged or not, although it can stop reading the channel. For each message it weighs the channel's recent messages, the channel's memory, and any instructions that an admin has set or a channel member has asked it to remember. A remembered instruction is the input that any member can add.

1. **Pick the kinds of messages** you want Claude to handle, such as questions about the deploy process.
2. **Post the instruction in the channel itself** and ask Claude to remember it:

   ```
   @Claude remember for this channel: answer questions about the deploy process without waiting to be tagged
   ```

3. **Expect it to cover the whole channel.** Claude saves the instruction to channel memory and applies it to everyone's messages there, not only yours.
4. **Name heavier work explicitly.** A working session is what Claude starts in a message's thread when the message needs investigation, tools, or a longer exchange. Under **Respond automatically**, an untagged message gets one only if someone in the channel has told Claude to pick up that kind of work.

Channel memory also holds a record of how people respond. Claude notes whether members act on its unprompted replies or ignore them, and it replies less in a channel that ignores them.